# Worked Example: Growing a Webinar Request in Claude Duet

A marketer is running a webinar and wants help from Claude Duet, a proactive agent that can keep working while she is away. Her request passes through three sizes.

**A task:** "Write the webinar invite."

**A routine:** "Send me the sign-up count each morning."

**A goal:** "Help me get 200 webinar sign-ups by May 6. Draft a plan for the materials, promotion, and follow-up. Check the count each morning, and if it's low, work out what to try next."

The invite is one step toward something larger. If she hands over one task at a time, she is still the person who kicks off and coordinates all the follow-up. The third version tells Claude Duet what success looks like, which lets it help plan the steps, spot problems early, or adjust as things change.

Before sending the goal, she connects her apps and turns on notifications. Four habits then carry the delegation:

1. **Share intent.** She states the result, 200 sign-ups by May 6, and adds why it matters.
2. **Check the work.** She reviews the plan first and later compares the results with the goal.
3. **Keep the goal current.** If her target or priorities change, she tells Claude Duet.
4. **Give feedback.** After reading the invite, she says what was good, what to change next time, and why. This helps Claude Duet understand the goal better.